# Questions about where Claude Sonnet 5.5 puts its thinking and working

**My client reads the first content block and gets nothing to display. Why?**
A Claude API response from Claude Sonnet 5.5 is a list of typed blocks, and the first is not guaranteed to be text. With adaptive thinking it may be a `thinking` block whose `thinking` field is blank, since `display: "omitted"` is the default. With `between_tools`, the setting for no up-front thinking, it may be a progress-update `thinking` block.

**Why do `thinking` blocks appear under `between_tools` at all?**
They carry the notes that Claude Sonnet 5.5 writes between tool calls, whenever a note is longer than a sentence or two. You see a summary. Return each block untouched with the assistant turn, and the model gets back the note in full.

**Should my prompt also forbid thinking?**
No. With `between_tools`, such an instruction makes Claude Sonnet 5.5 more likely to put internal XML tags into its visible output, so take it out.

**I ask for JSON in the prompt and get reasoning mixed into the text. Can it go elsewhere?**
Yes. Adaptive thinking at `xhigh` effort leads Claude Sonnet 5.5 to solve the problem in its thinking and almost always return only the JSON. Output tokens total about what `high` uses, because the working has relocated. Note that `xhigh` does not accept `between_tools`.

**Could one request do the reasoning and another write the JSON?**
That design reached high accuracy and high JSON compliance when tested on Claude Sonnet 5.5, at the price of very high cost and latency.